**Page-to-image conversion in PDF support**

Page-to-image conversion is the part of the Claude API's PDF support that makes non-textual content available to the model. Each page becomes an image, delivered together with the text extracted from it, so a prompt can request insights on charts, diagrams and other visual elements. All active models, `claude-opus-5-6` among them, support PDF processing. Since the feature relies on Claude's vision capabilities, the limitations and considerations of other vision tasks apply here too.